Any app that streams Claude's output can see a response cut short by a safety classifier without having enabled anything, sometimes after part of the text is already on screen. The behavior is called a streaming refusal, and its status is "always on" for the Messages API as well as for Managed Agents (beta, on the Claude API and Claude Platform on AWS). A stream handler for either product therefore needs to detect the refusal and discard the partial text.